A sales engineer is writing an internal guide for colleagues who look up prospects through Claude. He wants the exact names of the functions involved in finding people and companies, so that teammates recognize them.

The Lusha plugin for Claude, which finds and enriches business-to-business contacts and companies, lists 24 tools. Eleven of them concern search and prospecting. Two are general searches: `contacts_search` and `companies_search`. Three prospecting tools carry "contact" in their names: `prospecting_contact_search`, `prospecting_contact_enrich` and `prospecting_contact_filters`. A matching three carry "company": `prospecting_company_search`, `prospecting_company_enrich` and `prospecting_company_filters`. The group is completed by `decision_makers_search`, `lookalike_companies` and `lookalike_contacts`.

In his guide, the engineer notes the pattern: each prospecting trio has a search tool, an enrich tool and a filters tool, once for contacts and once for companies.